Summarizing a Claude API conversation does not have to rewrite its latest exchanges. Recent turns can follow the summary verbatim, and their thinking can remain valid on models with preserved thinking. The timing belongs to the developer, and the summarizing request is able to run in the background. These are properties of on-demand compaction in the Messages API, in beta under the `compact-2026-09-04` header.